**What is that `betas` argument doing in the file list call?**

*A colleague's snippet for collecting a Claude Managed Agents session's results has a `betas` array inside `files.list`. We're already under `client.beta`, so can I drop it?*

Leave it in. The SDK call for listing files that a Managed Agents session produced passes the `managed-agents-2026-04-01` beta on the call itself, next to `scope_id`. In TypeScript syntax:

```ts
const files = await client.beta.files.list({
  scope_id,
  betas: ["managed-agents-2026-04-01"],
});
```

Over HTTP, the same Files API List operation is `GET /v1/files?scope_id=...`. The `scope_id` identifies the session, and the results are the files that this session wrote to `/mnt/session/outputs/`. Without `scope_id`, the list covers all files uploaded to your account.